The logging middleware of a freight-tracking chatbot crashes now and then, because it expects every Claude API response to say which workspace handled the call. The crashes cluster around a mistyped key and a nightly job that lists workspaces through the Admin API.

Both cases match documented behavior. The `anthropic-workspace-id` response header carries the ID of the workspace (a division of an organization's API usage) that a credential resolved to, and it is missing in two situations. One is a credential that resolves to no workspace, as with Admin API requests. The other is a request that fails before authentication finishes, such as a 401 error. The mistyped key falls under the second case and the nightly job under the first. The middleware should treat the header as optional and record "no workspace" when it is absent.